Placeholders like "N/A", "TBD", "test" and "999999" count as suspicious values in a dataset, as do future dates in historical data and negative amounts where only positive ones are expected. Other potential problems are a "user_id" column holding only 50 distinct values, a supposedly categorical column with too many distinct values, duplicates in a natural key, extreme numeric skew that could affect averages, and encoding faults (mixed case in categorical fields, trailing whitespace, inconsistent formats). Along with high null rates, these are what the `/explore-data` skill flags in the data plugin of anthropics/knowledge-work-plugins.